**Cache diagnostics has to remember my last request to compare it. Doesn't that rule it out for ZDR entirely?**

Not entirely. For zero data retention (ZDR), cache diagnostics on the Claude API has qualified eligibility, and restrictions apply to Covered Models.

What the feature remembers is not the request text. Your prompts and Claude's outputs are not stored. The thing that is kept is a fingerprint made of cryptographic hashes and token-count estimates, and it is retained briefly so the API can compare it against your next request and report where the prompt prefix diverged. The fingerprint is created only for requests that include the `diagnostics` object, which is the opt-in for the feature.